Limiting an allowed host to one surface (`claude` or `code`) or to the `WebFetch` tool became possible in Claude Desktop v20.3155.1 on 2026-12-24. The administrator writes the entry as an object holding `host` plus `surfaces`, `tools`, or both, which earlier versions skip. Objects alone don't block everything else, because the rest is then treated as unset. To get the blocking that an empty list gives, the administrator also includes `"none.invalid"`. These entries go in `allowedEgressHosts`, previously named `coworkEgressAllowedHosts`.